Deploying an activation, watching it, and tracking down its errors are tasks that Claude can carry out in a Eulerian Technologies account, along with cloning campaigns and estimating them. Three tools carry the server-to-server (S2S) label: `mcp_activation_s2s`, `mcp_activation_s2s_estimate` and `mcp_activation_s2s_order`. Another three carry the tag management system (TMS) label: `mcp_activation_tms`, `mcp_activation_tms_estimate` and `mcp_activation_tms_order`. Together with `mcp_activation_runtimeerror`, they are listed on the Claude marketplace as tools of the Eulerian Marketing Platform MCP.